**Passive fan-out runs in the MCP Inspector**

A passive fan-out run is `--load-subscribe` used without any tool. The MCP Inspector makes no calls; its subscribed sessions simply listen for the server's own resource updates for `--load-duration`. For each update, the clock starts when the first subscriber receives it. The resulting delivery latency therefore describes how spread out the fan-out is across subscribers, and it does not give the fan-out's absolute cost.

```bash
mcp-inspector --cli https://example.com/mcp --method tools/call --load \
  --load-subscribe feed://live --load-subscribers 50 --load-duration 30
```